**New to Managed Agents. I made a `limited` environment with no hosts listed, and web search finds nothing. Is it broken?**

That's expected. In Claude Managed Agents (beta), a `limited` environment's `allowed_hosts` also limits the web tools, and with no entries neither `web_search` nor `web_fetch` returns anything. Add the host you need (Python SDK):

```python
environment = client.beta.environments.create(
    name="support-agent",
    config={
        "type": "cloud",
        "networking": {
            "type": "limited",
            "allowed_hosts": ["help.example.com"],
        },
    },
)
```

A tool with no list of its own then returns pages and results only from hosts in `allowed_hosts`. Set `allowed_domains` on each tool as well. Any host added for a web tool is also open to code in the sandbox.